**Finding user and workspace IDs in a revoked key's `APIKey` object**

A workspace ID and user IDs appear in the example response to the Claude API's irreversible Revoke API Key call. The value `wrkspc_01AbCdEfGhJkLmNpQrStUvWx` is a `workspace_id` paired with type `"workspace"`, found inside `scope`. The value `user_01WxYzAbCdEfGhJkMnPqRsTu` shows up twice: as a `user_id` with type `"user_actor"` inside `principal`, and as an `id` with type `"user"` inside `created_by`. All three objects belong to the returned `APIKey`.

```json
"scope": {
  "type": "workspace",
  "workspace_id": "wrkspc_01AbCdEfGhJkLmNpQrStUvWx"
}
```